**The `mcp-tunnel` namespace may already exist from when I tried the sample MCP server. How do I load my token and cert without tripping over that?**

Use the dry-run form of namespace creation, which is a no-op when the namespace is already there. For a manual (no programmatic access) Helm install of MCP tunnels on Claude Platform, a research preview feature, run it first and then create the two Secrets:

```bash
kubectl create namespace mcp-tunnel --dry-run=client -o yaml | kubectl apply -f -
kubectl -n mcp-tunnel create secret generic mcp-tunnel-token \
  --from-literal=tunnel-token='eyJ...'
kubectl -n mcp-tunnel create secret generic mcp-tunnel-cert \
  --from-file=tls.crt=data/tls.crt \
  --from-file=tls.key=data/tls.key
```

Replace `eyJ...` with the tunnel token from the Claude Console. The two files are the server certificate and key you generated with `openssl`.